The `/workflows` view in Claude Code lets you stop a dynamic workflow run (a script that coordinates many subagents) at any moment, and stopping usually keeps the work that has already completed. It pairs well with a trial run: before committing to a large task, point the workflow at a small slice, for example a single directory or a narrowly framed question, and see how much it spends.